Aiko is writing an automated test for the step in her recipe app that registers each new subscriber with Anthropic. She needs to decide what counts as success and which value to save in her users table.

The step calls the Claude API's beta Create User Profile endpoint, `POST /v1/user_profiles`. A successful call returns HTTP status 200 and a JSON object whose `type` is `"user_profile"`. The value to keep is `id`, which her server sends on later requests made for that subscriber. In Anthropic's example response the ID begins with `uprof_`; the two relevant fields look like this:

```json
{
  "id": "uprof_011CZkZCu8hGbp5mYRQgUmz9",
  "type": "user_profile"
}
```

Her test can assert the 200 status and the `type` value, then check that the `id` string was written to the subscriber's row.